**Headers passed to a request hook**

A request hook, the `request` executable of Claude Code's self-hosted Agent Proxy, reads `Host` first and then the headers that the session sent. Two kinds are missing: `Proxy-Authorization`, and any header listed in `SELF_HOSTED_AGENT_PROXY_STRIP_HEADERS`. The session's `Authorization` header arrives with its real value, and so do redacted headers. When a header is repeated, the hook gets one line holding the value that the proxy forwards.